An airline's lost-baggage form uses Claude to pull flight numbers and bag descriptions out of passenger messages. Moving from Claude Haiku 4.5 to Claude Haiku 5.5, the team split the tokenizer work between two people: one to adapt the request builder and response parser, one to review numeric limits.

For the tokenizer change, the first person has nothing to do. How text is divided into tokens has no bearing on the shape of requests or responses. The second person has real work, because anything measured or budgeted in tokens moves; the same text counts about 30 percent higher, varying with content.

The parser may still need an edit for a separate reason. Adaptive thinking is on by default in Claude Haiku 5.5, so a response can open with `thinking` blocks, and code should select blocks by `type` instead of position.